Every Claude Code session on Lena's test server fails a connectivity check. The process that hosts the sessions doesn't trust the certificate that her company's gateway presents.

This is a special case of direct registration with the self-hosted Agent Proxy. When a Claude Code self-hosted runner itself can't reach the proxy or doesn't trust its listener certificate, Lena should first reopen the runner's direct access to the Anthropic API. Then she sets this on the runner:

```bash
SELF_HOSTED_RUNNER_SKIP_AGENT_PROXY_CHECK=1
```

It goes in place of the `--no-agent-proxy-session-tokens` flag or the `SELF_HOSTED_RUNNER_NO_AGENT_PROXY_SESSION_TOKENS` variable. Without it, each session fails the runner's proxy check. With it, the runner registers directly with Anthropic, and the runner and its sessions hold tokens that also work without the proxy. While direct access is open, sessions can reach the Anthropic API without the proxy.